**Must I move to a newer Claude model before I can trace it with OpenTelemetry?**

*One service is pinned to `claude-haiku-4-5-20251001`, another to `claude-sonnet-4-6`. I'd rather not migrate just to get spans.*

Neither service needs to migrate, because both models are supported. OpenTelemetry tracing with the Anthropic SDK supports these model IDs:

- **Haiku:** `claude-haiku-5-5`, `claude-haiku-4-5-20251001`
- **Sonnet:** `claude-sonnet-5-6`, `claude-sonnet-5-5`, `claude-sonnet-5`, `claude-sonnet-4-6`
- **Opus:** `claude-opus-5-6`, `claude-opus-5-5`, `claude-opus-5`, `claude-opus-4-8`, `claude-opus-4-7`, `claude-opus-4-6`, `claude-opus-4-5-20251101`
- **Mythos:** `claude-mythos-5-2`, `claude-mythos-5-1`, `claude-mythos-5`, `claude-mythos-preview`
- **Fable:** `claude-fable-5-2`, `claude-fable-5-1`, `claude-fable-5`

The upgrade that setup does call for is the Anthropic SDK itself, which you install or update to the latest version.